Users of a trip-itinerary app can tap "Discard this plan." So far the button only hides the row in the app's own database, while the agent run behind the plan still exists on Claude Platform.

In Claude Managed Agents, that run is a session, created from an existing agent and an environment. The Anthropic Java SDK removes one through its beta namespace when given the session's ID:

```java
client.beta().sessions().delete(session.id());
```

The developer stores the session ID beside each plan and makes this call from the discard handler. It lives under `sessions()`, separate from `client.beta().environments().delete(environment.id())`, which removes an environment and works only if no sessions reference it. The agent is persistent, so its stored ID goes into `client.beta().sessions().create` again when the traveler starts the next plan.